**We write Go and C#, but I've only seen the Python version of Anthropic's Claude ticket router. What's the ticket variable called for us, and where does it go?**

Use `ticketContents`, the name shared by the Go, C#, TypeScript, and Java versions. PHP writes it as `$ticketContents`. Python calls it `ticket_contents`, where it's the argument of `classify_support_request` and gets interpolated through an f-string. An abbreviated version:

```python
def classify_support_request(ticket_contents):
    classification_prompt = f"""You will be acting as a customer support ticket classification system.

    Here is the customer support request you need to classify:

    <request>{ticket_contents}</request>
    """
```

Placement is the same in every language: the prompt is a template, and the ticket's text is inserted between the opening and closing `<request>` tags.